**How does `auth.claude.com` know a pushed authorization request really comes from my back end? I was about to add an Authorization header.**

The proof goes in the JSON body that you post to `/v1/oauth/par`. For Sign in with Claude (beta), include two fields, `client_assertion_type` and `client_assertion`:

```python
"client_assertion_type": JWT_BEARER,
"client_assertion": client_assertion(),
```

Here `JWT_BEARER` is your constant for the assertion type, and `client_assertion()` is your function that returns the assertion: a short-lived JSON Web Token (JWT) issued by your identity provider. Its `aud` claim must equal the **Expected audience** on your app's **Client authentication** tab. A public client has no client assertion, so it drops both fields. An app that has a client secret sends `client_secret` in their place.